**Postmortem: a regenerated schema broke invoice extraction**

*Background.* A Python service extracts invoice fields with claude-sonnet-4-6 and Claude structured outputs, which constrain the response to a JSON schema sent in `output_config.format`. A build step copies that schema out of an OpenAPI spec.

*What happened.* After the spec was revised, the Claude API returned a 400 error for every extraction request.

*What was ruled out.* The on-call developer first suspected the model. It was not the cause. Raw schemas work with claude-sonnet-4-6, as they do with the other supported 4-generation models: claude-opus-4-8, claude-opus-4-7, claude-opus-4-6, claude-opus-4-5-20251101 and claude-haiku-4-5-20251001.

*Cause.* The revised schema contained a feature that structured outputs don't support. Such features produce a 400 response and must be taken out before sending.

*Also found.* The copy still held OpenAPI's `nullable`. Keywords from outside JSON Schema have to be removed as well, and the build step never did so.

*Fixes.*

1. The build step now deletes `nullable` and any other keyword that isn't part of JSON Schema, and it removes unsupported features.
2. The result then goes through `transform_schema()` from the `anthropic` package, which relocates constraints that the API doesn't support into field descriptions:

```python
from anthropic import transform_schema

prepared = transform_schema(cleaned_schema)  # cleaned_schema: dict from fix 1
```

3. A developer reviews `prepared` whenever the spec changes. Review is possible because the function hands back the schema and sends nothing, in contrast to `client.messages.parse()`. It also accepts a Pydantic model, should the team define invoices that way later.